**My tunnel came up fine yesterday, but in a new SSH session the token variable is empty. Shouldn't Compose remember it?**

It doesn't. In a Docker Compose deployment of Claude Platform MCP tunnels (research preview), the compose file takes `TUNNEL_TOKEN`, the tunnel token passed to the cloudflared container, from the host environment and supplies no default value. That means repeating the export in each fresh shell and again after a reboot. With programmatic access, the token is read from the `data/` directory inside `mcp-tunnel/`:

```bash
export TUNNEL_TOKEN=$(sudo cat data/tunnel-token)
docker compose up -d
```

If you provisioned the tunnel manually, export the token you copied from the Claude Console instead, as in `export TUNNEL_TOKEN='eyJ...'`.